Enabling a federation rule for a second workspace changes what clients must send: a JWT-for-token exchange that omits `workspace_id`, or names a workspace outside the rule's set, now fails. The same holds for rules enabled for all workspaces, while a rule enabled for just one workspace scopes the token there. Separately, Anthropic refuses the exchange whenever the service account lacks membership in the chosen workspace. These are the two workspace-related failure cases in Workload Identity Federation for the Claude API.